Katarina, a data engineer, picked a second model to review her pipeline changes in Claude Code. A notification appeared, and the reviews never came.

She had configured the advisor tool, a deprecated feature through which the main model consults another model at key moments. The pairing of main model and advisor gets checked twice: Claude Code validates it before sending a request, and the API validates it again.

Claude Code leaves the advisor unattached in two cases. When the advisor ranks below the main model, it isn't attached to the main model's requests, and both the `/advisor` command output and a notification show this. When Claude Code doesn't recognize the main model or the advisor model, the advisor isn't attached either.

She should read that message, confirm that both are models Claude Code recognizes, and use `/advisor` to pick one that ranks at or above her main model.